# How to prepare a Claude Agent SDK agent for a long run

The context window does not reset between turns in a Claude Agent SDK session, so a long task needs some planning. These steps apply to both the Python and TypeScript SDKs.

**1. Move subtasks into subagents.** Only a subagent's final response comes back to the main agent. The main context therefore grows by a summary, and the transcript of the subtask stays out of it.

**2. Trim each subagent's tools.** Tool definitions occupy context space. List the smallest workable set in the `tools` field of the `AgentDefinition`.

**3. Check how MCP schemas load.** By default, MCP tool search holds back MCP tool schemas and loads them when they are needed. If tool search is switched off, or has fallen back to upfront loading, every request includes all schemas from every MCP server. A handful of tool-heavy servers can then take up significant context before any work starts.

**4. Tell the compactor what matters.** Near the auto-compact window, the SDK summarizes older history by itself, retaining recent exchanges and key decisions. Add a section to the project's CLAUDE.md that names what the summary must keep. The header text is your choice, because the compactor reads CLAUDE.md like other context and goes by intent:

```markdown
# Summary instructions

When summarizing this conversation, always preserve:
- The current task objective and acceptance criteria
- File paths that have been read or modified
- Test results and error messages
- Decisions made and the reasoning behind them
```

**5. Log compaction events.** Watch the stream for `type: "system"` with `subtype: "compact_boundary"`. TypeScript code receives an `SDKCompactBoundaryMessage`, and Python code receives a `SystemMessage`.